After an afternoon of corrections, a revenue operations lead finally has Claude extracting contract terms the way her company wants. Four colleagues do the same job with their own prompts, and each emails her a separate list of problem deals.

She can turn the work into a skill in Claude Cowork. A plugin skill is a starting point that can be customized with her practices, and a completed task can be saved as a skill of her own. One prompt covers either route:

```
Make what we've done in this task so far into a skill, or edit the /journal-entry skill with my feedback.
```

`/journal-entry` comes from the Finance plugin. Her customized contract-to-ledger skill then carries the field list, the policy memo and her definition of a standard deal. Once she shares it, every revenue accountant runs the same extraction and the exceptions land in one list.